Gumloop treats agent building as shared work. Its Claude Marketplace listing says that teams on this AI agent platform share three things across the company: agents, skills and knowledge. Under the heading "Build agents together," the listing explains that colleagues can build, test and publish agents collaboratively, and can then improve them as a group by drawing on shared knowledge and skills.